In the Compliance API remote session list (Claude Enterprise only), `claude_project_id` holds the ID of the project that a cloud session belongs to. A claude.ai project ID has the prefix `claude_proj_`, and in the new projects experience the prefix is `chan_`. The field is `null` for a session outside any project. It can also be `null` for a session that remains after its project in the new projects experience was deleted.